While porting a curl command from Anthropic's direct API to her company's AWS route, Fatima swapped the URL and added request signing. She now wants a checklist of headers, since she suspects the ported command lacks some.

The command calls the beta Create Environment endpoint on Claude Platform on AWS, at `https://aws-external-anthropic.$AWS_REGION.api.aws/v1/environments`. Anthropic's example for that platform sends five headers. Three are shared with the Claude API version, and two are additions: the AWS session token and the workspace ID.

```bash
-H 'Content-Type: application/json' \
-H 'anthropic-version: 2026-10-21' \
-H 'anthropic-beta: managed-agents-2026-04-01' \
-H "x-amz-security-token: $AWS_SESSION_TOKEN" \
-H "anthropic-workspace-id: $ANTHROPIC_AWS_WORKSPACE_ID" \
```

`x-amz-security-token` carries the value of `AWS_SESSION_TOKEN`, and `anthropic-workspace-id` carries `ANTHROPIC_AWS_WORKSPACE_ID`. The `Authorization: Bearer $ANTHROPIC_API_KEY` line from the direct version is absent, because the request is signed with the curl options `--aws-sigv4 "aws:amz:$AWS_REGION:aws-external-anthropic"` and `--user "$AWS_ACCESS_KEY_ID:$AWS_SECRET_ACCESS_KEY"`.